# Claude apps gateway sign-in and Code Mode

A Claude apps gateway sign-in adds two steps to the fix for `it isn't offered yet through a gateway or proxy`, a reason Claude Code shows when its experimental Code Mode (tool calls made from JavaScript) doesn't start. Besides removing the gateway's settings and key, delete the gateway's entries from your user settings and run `/logout`. Note the side effect: `/logout` removes saved MCP server logins and plugin secrets too. If your administrator set up the gateway, you need it, or you use Claude for Government, turn off Code Mode instead.